Dense paragraphs are harder for Claude to follow than organized sections, so a wall of prose mixing test commands, coding standards and workflow notes is a weak way to instruct it. In Claude Code, the fix is to sort related instructions into groups, give each group a markdown header, and write the items as bullets. This layout advice applies to CLAUDE.md, the file where you record persistent instructions for Claude.